**Hex values for the Claude button, light and dark?**

The sign-in and Linked billing buttons in Claude Platform OAuth (beta) share one design, with these colors:

| Part | Light | Dark |
| --- | --- | --- |
| Background | `#FFFFFF` | `#141413` |
| Background on hover | `#F5F4ED` | `#262624` |
| Text | `#141413` | `#FAF9F5` |
| Border | `#87867F` | `#73726C` |

Notice that `#141413` appears twice: it is the text color on the light button and the background on the dark one. The dark button's text is `#FAF9F5`, not pure white. You may choose between the two versions, but the values themselves are fixed. On the web, the `claude-button` class gives the light colors, and adding `claude-button-dark` beside it switches to the dark ones.